Take a host that already has a credential in Claude Tag and that a Bundle then blocks on port 443. The existing credential is weighed against the block by the order of precedence: channel Bundles come before workspace Bundles, and a block wins within one level. A second credential for the same host is another matter, because the beta Claude Tag API (Claude Enterprise organizations only) refuses to add it and returns `credential_host_restricted`. Both outcomes come from the same block entry.